People who prefer speaking to typing can give Claude their input by talking, whether they are on a desktop or a mobile device. The Claude apps feature that allows this is dictation. Anthropic stated its availability on mobile and desktop in "What's new in Claude: Turning Claude into your thinking partner," published on November 20, 2025.